**Q: How long does the end-to-end eval in the Cookbook RAG guide take?**

In the recorded run of the Claude Cookbook guide "Retrieval augmented generation" (July 2, 2024), the end-to-end evaluation of the basic RAG pipeline took roughly 5 to 6 seconds per question on a set of 100 questions. After the first 10 questions, the running accuracy stood at 0.70. That run generated answers with Claude 3 Haiku and judged them with Claude 3.5 Sonnet, so expect different absolute scores on current models.

Running the evaluations in full can also hit rate limits, depending on your usage tier. Consider skipping the full end-to-end evaluation if you want to conserve tokens.